The developer of a Spanish conversation-practice app assumed that Claude would notice the same lesson plan arriving on every turn and stop processing it from scratch. Yet `cache_read_input_tokens`, the usage field counting reused tokens, stays at zero.

On the Messages API, prompt caching is opt-in, and a request enables it with `cache_control`. At the top level, that field turns on automatic caching, which places the breakpoint on the last cacheable block and moves it forward as the conversation grows. On individual content blocks, it sets explicit breakpoints, up to 4, for fine-grained control over what gets cached.

Automatic caching suits this multi-turn app. In Python:

```python
client = anthropic.Anthropic()

response = client.messages.create(
    model="claude-opus-5-6",
    max_tokens=1024,
    cache_control={"type": "ephemeral"},
    system=lesson_plan,
    messages=history,
)
print(response.usage.model_dump_json())
```

Here `lesson_plan` and `history` are the app's own variables.